People who attest on the claude.ai Security posture page should be told before a security tool begins gathering their details through the Compliance API. The reason is that those details count as personal data, and whatever the tool stores will still exist after the person is no longer a member. The values concerned are the user ID, email address, IP address and user agent on attestation activities in the Activity Feed, plus the user ID in the results endpoint's `attested_by` field.